**Q: Pilot went well. What does "scaling" Claude actually involve?**

Phase 3 ("Scale") of Anthropic's Claude adoption roadmap for financial firms takes the plugins and skills that worked during the pilot and rolls them out to more teams through admin-managed plugin marketplaces. New hires benefit too, because they start on day one with workflows already encoded; Anthropic says onboarding is faster and the whole team can work more efficiently.

The roadmap lists what a firm can expect to see at this stage: skills shared across teams, new hires ramping on encoded workflows, and declining support tickets of the "how do I do this" kind.